**Getting more Claude usage than your plan includes**

If you need more Claude usage than your allowance provides, first check which plan you have. Subscribers on Pro, Max, Ultra, Team or a seat-based Enterprise plan can buy additional usage in the form of usage credits. An organization whose Claude usage is based on consumption is on the other kind of Enterprise plan, the usage-based Enterprise plan.